**Q: What does a custom skill for Claude Managed Agents consist of, and must I zip it first?**

A custom skill is a directory that contains a `SKILL.md` file plus any supporting files. Zipping is optional: you can upload the directory to your workspace either as a zip archive or as individual files.

Creating the skill returns an ID of the form `skill_*`, for example `skill_01AbCdEfGhIjKlMnOpQrStUv`. Keep that ID, because it is what you reference when attaching the skill to an agent in Claude Managed Agents (beta). It goes in the `skill_id` field of an entry in the agent's `skills` array, with `type` set to `custom`.